A ferry operator wants its terminal help kiosks left unchanged until the end of summer 2027. The kiosks answer passenger questions with Claude Fable 5.1, and the contractor who built them has seen the word "legacy" beside the model's name and fears a sudden shutdown.

The model's lifecycle details on Claude Platform answer the worry. Claude Fable 5.1, released on September 1, 2026, has the status "Active (legacy)": it remains available, although Claude Fable 5.2 is the current Fable model. Its retirement is set for not sooner than September 1, 2027.

That wording gives the earliest possible date, and it makes no promise about the period afterward. The contractor can therefore count on Claude Fable 5.1 through August 2027 and should schedule any move to Claude Fable 5.2 with September 1, 2027 in mind.